**`send_query` in a multi-turn monitoring conversation**

`send_query` is a Python wrapper that the Claude Cookbook's Observability Agent notebook (published September 12, 2025) imports from its own module, `observability_agent.agent`. It belongs to the cookbook, and the notebook's agents are built on the `claude_agent_sdk` package. The first turn is a plain call with only a prompt. The second turn adds `continue_conversation=True`.

```python
from observability_agent.agent import send_query

result1 = await send_query("What's the current CI status for facebook/react?")

result2 = await send_query(
    "Are there any flaky tests in the recent failures? You can only make one tool call.",
    continue_conversation=True,
)
```